**Can I pay for quicker responses from Claude Opus 5.5?**

*Our users watch Claude Opus 5.5 write long answers and complain about the wait. I'd like to stay on this model, and I'm fine with spending more. Is there an option for that?*

Yes, the feature is called fast mode. It delivers faster output from Claude Opus 5.5 at premium pricing, so you keep the same model and trade extra cost for output speed. Because the pricing is premium, don't budget fast mode traffic at the base Claude Opus 5.5 rates of $4 per million input tokens and $20 per million output tokens. Look up the fast mode price before estimating your spend.